A Go or C# developer raises `MaxTokens`, a Java or PHP developer raises `maxTokens`, and the underlying Claude API name for the limit is `max_tokens`. All of them are fixing the same structured outputs problem: a result that is incomplete, brief or blank and may not fit the schema. Such a response can end without having reached the limit, so a small output doesn't rule out truncation. The marker to look for is `stop_reason: "max_tokens"`.